A bioinformatician named Grace had Claude Code start a memory-hungry alignment job in the background on her Mac, then left for a long lunch. The job was gone when she returned.

One Claude Code default matches this symptom. On macOS and Linux, it terminates background shell commands when two conditions hold together: the operating system reports critical memory pressure, and the session has sat idle for 30 minutes without a turn or subagent running.

To keep Claude Code from terminating them, Grace sets an environment variable, available in v2.1.193 or later:

```bash
export CLAUDE_CODE_DISABLE_BG_SHELL_PRESSURE_REAP=1
claude
```

Adding the `export` line to `~/.zshrc` makes it apply to every session. Her labmate on Windows gains nothing from it, since Windows provides no memory-pressure signal and the variable has no effect there.